Tomás, a data analyst at a freight broker, has been asked to chart phone activity for the whole company instead of one employee at a time. He needs to know which request returns records for everyone.

The Call Logs tag of the Zoom Phone API answers this. A tag is a group of related operations, and this one holds 15 of them, according to the Phone reference in the partner-built Zoom plugin in Anthropic's knowledge-work-plugins repository. Despite its name, the tag includes both call history and call log endpoints, and each kind has an account-level request:

```
GET https://api.zoom.us/v2/phone/call_history
GET https://api.zoom.us/v2/phone/call_logs
```

The first, with operation ID `accountCallHistory`, gets the account's call history. The second, `accountCallLogs`, gets the account's call logs. Neither path contains a user ID. Scopes are defined per operation, so Tomás checks Zoom's API Hub page for each before implementing.